**Looking back over several days of coding-agent work**

Sessions broken down by day and project, the files edited most often, and each lesson Cognee distilled into its knowledge graph over the period make up a multi-day review of a user's own coding-agent sessions. In Claude Code, the Cognee Memory plugin generates this review through the component named `cognee-digest`.